`tres-export-3rd-party-contacts`, a skill in the TRES Finance plugin for Claude Code, sends all of its GraphQL calls through one MCP server, **user-tres-finance**, using that server's `execute` tool. Its first workflow step is authentication: Claude is told to call `get_viewer` with no arguments. That call confirms the session is active, and Claude notes the organization name at the same time.